**What the base64 PDF document block covers**

The base64 PDF document block, the Claude API content block that carries a base64-encoded PDF to Claude, works for more than a file's written text. It also works for the PDF's visual elements, such as charts and graphs. Both kinds of content are covered by the same block, which in Python (with the encoded file in `base64_string`) is written as:

```python
{"type": "document", "source": {"type": "base64", "media_type": "application/pdf", "data": base64_string}}
```